Choosing among Anthropic's, Amazon's, Google's and Microsoft's platforms does not decide whether Claude can reason before answering. Microsoft Foundry supports it. So do Amazon Bedrock, Amazon Bedrock (bedrock-runtime) and Claude Platform on AWS, both the Google managed and Anthropic managed versions of Claude Models on Google Cloud, and the Claude API. That makes seven platforms, each covering all models. The route they share is thinking through the Messages API.